A data analyst cleaning up SQL scripts in Claude Code gets interrupted by the question "How is Claude doing this session?" She hesitates, unsure whether answering sends her whole conversation along with it, and wonders whether dismissing it is any different.

This prompt is Claude Code's session quality survey, and responding records only the rating. That holds for every response, including selecting "Dismiss". As part of the rating prompt itself, Anthropic does not collect or store conversation transcripts, inputs, outputs, or other session data. The survey is a simple product satisfaction metric, unlike thumbs up/down feedback or `/feedback` reports. She can rate the session freely. A separate, optional follow-up about sharing the transcript may appear afterward, and it uploads nothing unless she explicitly selects Yes.